# Porting notes: skills and hooks from Python to TypeScript in the Claude Agent SDK

## Skill options

Skills are markdown files of knowledge or workflows that the agent loads when relevant. Enabling all user and project skills differs mainly in naming style.

```python
ClaudeAgentOptions(
    setting_sources=["user", "project"],
    skills="all",
    allowed_tools=["Read", "Grep", "Glob"],
)
```

```typescript
options: {
  settingSources: ["user", "project"],
  skills: "all",
  allowedTools: ["Read", "Grep", "Glob"]
}
```

The `skills` option keeps its name and controls which skills the main agent can invoke. It accepts `"all"`, a list of skill names, or `[]` to switch every skill off. If your Python code also passes a `tools` list, carry its `"Skill"` entry across, because Claude needs that tool to invoke skills.

## Hook registration

A programmatic hook is a callback passed to `query()`. Python wraps it in a `HookMatcher`, and TypeScript uses an object literal.

```python
hooks={"PreToolUse": [HookMatcher(matcher="Bash", hooks=[audit_bash])]}
```

```typescript
hooks: { PreToolUse: [{ matcher: "Bash", hooks: [auditBash] }] }
```

## Callback signatures

In Python the callback is declared as `async def audit_bash(input_data, tool_use_id, context)`. The first argument is a HookInput dict whose keys include `tool_name`, `tool_input` and `hook_event_name`. The second is the ID of the intercepted tool call, typed `str | None`. The third is a HookContext reserved for future abort-signal support.

The TypeScript counterpart can be typed `async (input: HookInput): Promise<HookJSONOutput>`. Since `HookInput` is a union discriminated by `hook_event_name`, begin the ported function with a guard so that the compiler knows the event's `tool_input` shape:

```typescript
if (input.hook_event_name !== "PreToolUse") return {};
```